An engineer at a logistics company is writing a timeline of the route-notes assistant that her team built in 2024. One group called Claude through the Claude API, another through Amazon Bedrock, and a third through Vertex AI. She needs to record when all three could first have used Claude Sonnet 3.5.

One date covers them: June 20, 2024. On that day Claude Sonnet 3.5 became available across the Claude API, Amazon Bedrock, and Vertex AI, and Anthropic described it at the time as its most intelligent model yet. Her timeline should keep this launch apart from a later event with the same model name. On October 22, 2024, an upgraded Claude Sonnet 3.5 became available on the Claude API.